For the newest day that the Claude Enterprise Analytics API can return, `connectors_used_count` in user activity may be understated. The field counts successful connector calls made in Cowork cloud sessions, which run in Anthropic-managed environments instead of on the user's machine, and it appears in `cowork_metrics` and `chat_cowork_unified_metrics.sessions`. Its value for the most recent available day can stay low until the next day's data arrives. This is separate from the gap for dates before November 9, 2026, which omit most cloud-session calls and are not restated.